Electronics hobbyists use a parts assistant that loads about 400k tokens of component datasheets into Claude Sonnet 4, with `context-1m-2025-08-07` attached to every request. In early April 2026, its author asked whether keeping that header would be enough to carry on.

Only until the end of the month. Anthropic announced on March 30, 2026 that the 1M token context window beta, which that header enabled, would be retired for Claude Sonnet 4.5 and Claude Sonnet 4 on April 30, 2026. After that date the header would have no effect on those models, and any request exceeding the standard 200k-token context window would return an error. A 400k-token prompt is well past that line. The migration targets were Claude Sonnet 4.6 and Claude Opus 4.6, which supported the full 1M window at standard pricing with no beta header, so she could switch models and drop the header.